An analyst who has Claude draft March variance commentary may want the controller to revise it, but only once it is ready. Until the analyst shares the draft, the controller and everyone else are unable to open it. After it is shared, the team can edit the commentary right inside Claude. The feature that works this way is Claude Docs.